**Q: Can the MCP maintainers propose deprecating a protocol feature just because they don't like it anymore?**

The policy asks for a concrete reason. SEP-2596, the Final Process proposal (created 2026-04-17) that defines the feature lifecycle for the Model Context Protocol specification, says a feature MAY be proposed for deprecation when at least one of three conditions holds:

1. Another feature has superseded it and covers the same use cases.
2. It presents a security, privacy, or interoperability risk that cannot be mitigated in place.
3. Ecosystem telemetry or SDK maintainer consensus indicates that adoption is negligible relative to its maintenance cost.

One condition is enough. Meeting it only opens the door to a proposal: the deprecation itself still requires its own SEP, which must argue its rationale against these criteria.